**How to Use the Voila API Plugin with Claude**

This guide covers the Voila API plugin from the Claude plugin marketplace, which its listing presents as a definitive integration guide for the Voila API by The Despatch Company.

**Step 1: Install the plugin.** The usage instructions in the listing apply once the plugin is installed.

**Step 2: Ask in plain language.** After installation, you can ask Claude about any Voila API operation. The listing suggests five prompts to try:

- "Create a shipment using Smart Shipping to a UK address"
- "How do I set up webhooks for tracking updates?"
- "Show me how to authenticate with the Voila API"
- "List available courier services and pricing for my parcel"
- "Help me integrate Voila with Mintsoft"

Smart Shipping, named in the first prompt, is the workflow with automatic courier selection. Mintsoft, named in the last, is a third-party platform whose integration the plugin documents.

**Step 3: Invoke the skill directly if you prefer.** A command is available as an alternative to asking a question. To call the plugin's skill yourself, use:

```
/voila-api
```

**Step 4: Query live data with the bundled scripts.** Alongside its documentation, the plugin ships with scripts in two languages, Node.js and Python. The listing says that these let you query live courier data and field requirements directly, so they suit questions about current courier information.